Timing indicates which claude-tag-oncall skill fits a request to @Claude in Slack. While an incident is live, asking in its channel "@Claude catch me up", "@Claude where are we?", "@Claude sitrep" or "@Claude write a customer-facing update" runs `incident-sitrep`. After mitigation, "@Claude write the postmortem" or "@Claude write up this incident" in that same channel runs `incident-postmortem`. At rotation change, a schedule usually does the triggering, though "@Claude run the handoff" works manually, and the skill is `oncall-handoff`.